**Q: We run everything on Kubernetes. Is there anything official for hosting Claude Managed Agents sandboxes on our own cluster, or do I have to build the deployment from scratch?**

You don't have to start from nothing. The sandboxes component of the `anthropics/anthropic-cli` repository covers this case. Its version 0.1.0, dated 2026-11-06, added three pieces for running Claude Managed Agents self-hosted sandboxes on Kubernetes: a Helm chart, a dispatcher and a sandbox image. Helm is a package manager for Kubernetes, and a chart is its installable package. "Self-hosted" means that the sandboxes run on infrastructure you operate, which here is your Kubernetes cluster. Version 0.1.0 of the sandboxes component is the release that introduced all three pieces together.